`axt-verify` exit status `1` marks a verification failure of the beta Access Transparency transparency log, and several causes concern checkpoints, the log's signed statements. A checkpoint fails with the wrong origin, without a valid signature from every built-in key, or as a malformed signed note, for example with a root hash that is not 32 bytes. A log that shrank or cannot prove it extends the saved checkpoint fails, as do two signed checkpoints for one tree size with different root hashes. A `--from` file fails if its signature does not verify under the built-in ECDSA key, and a `--from` or `--from-trusted` file fails with another origin.